A workforce planner at a utility company inherits a script that pulls agents' time sheets and status history from an older family of reports. She wants to identify each call before touching anything.

These calls belong to the "Reports(Legacy Reports)" tag of the Zoom Contact Center API, which has 7 operations, all GET. According to the endpoint inventory in the Zoom plugin for Claude (anthropics/knowledge-work-plugins), three of them are agent reports under `/contact_center/analytics/agents/`:

```
GET /contact_center/analytics/agents/leg_metrics
GET /contact_center/analytics/agents/status_history
GET /contact_center/analytics/agents/time_sheets
```

The first lists agent leg reports (`listAgentLegMetric`). The second lists an agent's status history reports (`listAgentStatusHistory`), and the third lists time sheet reports (`listAgentTimeSheet`). Her script uses the last two. The remaining four legacy operations are historical reports under `/contact_center/analytics/historical/`.